**Q: I've used XPO for years. I take it devexpress-xaf-business-logic-xpo in the Dx Xaf plugin is a standalone skill meant for every XAF project?**

No on both counts. In Dx Xaf, the Claude marketplace plugin for DevExpress XAF (eXpressApp Framework), devexpress-xaf-business-logic-xpo is a sub-skill of devexpress-xaf-business-logic, and its description says to load it when the XPO ORM is detected. It contains XPO-specific CRUD (create, read, update, delete) and business logic patterns for XAF applications. Among the topics it covers are UnitOfWork, Session, XPCollection, and XPQuery. The parent skill, devexpress-xaf-business-logic, handles XAF CRUD operations and business logic with IObjectSpace.